**`error_during_execution` after a failed sandbox check in the TypeScript Agent SDK**

`"error_during_execution"` is the `subtype` of the `result` message that `query()` reports in the TypeScript Agent SDK when an enabled sandbox fails its startup check. The message's `errors` field holds the reason. A single message `query()` call yields that error result and then throws, so put the loop in a try block to continue past the failure. Setting `failIfUnavailable: false` runs unsandboxed instead.

```typescript
try {
  for await (const message of query({
    prompt: "Build and test my project",
    options: { sandbox: { enabled: true } }
  })) {
    console.log(message);
  }
} catch (error) {
  console.log(`Session ended with an error: ${error}`);
}
```